Any replica of a Model Context Protocol (MCP) server can answer a call when the state key, for example a `basket_id` handle, arrives in the tool arguments and the state sits in shared storage. A gateway in front of such replicas, or in front of a fully stateless upstream, has no reason to pin requests to one instance. That is how SEP-2567, created on 2026-03-11, answers most proxies and gateways that depended on the removed `Mcp-Session-Id` header for sticky routing.